A performance marketer at a shoe retailer has a product page and a Monday deadline. She wants many different ad ideas to choose from, but she has only the link to the item and no time to brief a designer on each one. The Smart Ad Creator feature of the QuickDesign CLI (`@quickdesign/cli`) works from exactly that input. It turns a product URL into a single concept ad, or, in the mode called Advantage+, fans out 16 concepts in parallel.

Since she wants breadth, she uses Advantage+:

```bash
quickdesign ad-creator advantage-plus \
  --product-url https://kizik.com/products/bowen-black --wait -o ./ads
ls ./ads/
```

The URL here is the one from QuickDesign's README; she swaps in her own. The `./ads` folder ends up holding one .jpg per completed concept, so the count she sees reflects the concepts that finished.